A QA lead at an insurance software firm is writing guidance for testers who let Claude Code approve its own actions. She needs to explain when the automatic check can be wrong, and in which direction.

Anthropic's March 24, 2026 announcement of Claude Code's auto mode describes errors both ways. In auto mode, a classifier reviews each tool call before it runs and blocks the ones it considers risky. That classifier may still allow some risky actions. Anthropic gives two example conditions: when the user's intent is ambiguous, and when Claude doesn't have enough context about the environment to know an action might create additional risk. The classifier may also occasionally block benign actions, meaning harmless ones. At launch, auto mode worked with Claude Sonnet 4.6 and Opus 4.6. Her guidance can list both kinds of error and repeat Anthropic's recommendation to use isolated environments.